Last week Oskar, who contributes to an open-source Rust library in the evenings, committed edits from a Claude Code session and only later found that the project no longer compiled. He wants that caught before the session ends.

Anthropic's anthropics/claude-plugins-official repository includes the plugin-dev plugin, whose hook patterns reference has a Build Verification pattern. It places a prompt-based hook, one expressed as written instructions, on the `Stop` event with the matcher `*`:

```json
{
  "Stop": [
    {
      "matcher": "*",
      "hooks": [
        {
          "type": "prompt",
          "prompt": "Check if code was modified. If Write/Edit tools were used, verify the project was built (npm run build, cargo build, etc). If not built, block and request build."
        }
      ]
    }
  ]
}
```

The prompt checks whether the Write/Edit tools were used and, if so, whether a build such as `npm run build` or `cargo build` took place. If not, it says to block and request a build. The pattern is meant for catching build errors before committing or stopping work.